**Single request (Messages API)**

A single request is one Messages API request to Claude, with one answer back. It can hold more than the input itself. For a support ticket, the request can also carry the help articles that the developer's code looks up for that ticket, plus a few past replies the team liked, included as examples to follow. A single request built this way is usually enough for many features on Claude Platform.